**Predicting the winner when rules disagree**

An online school's developer is writing a small checker that predicts whether Claude can reach a given host from a given channel. His first draft assumes that any block, anywhere, settles the matter.

That assumption is wrong for Claude Tag. When several domain entries (allow or block rules for named hosts) or credentials match a request, the level counts first: Bundles attached to a channel take precedence over Bundles attached to its workspace. A block entry wins only among matches at the same level. A tutoring channel's Bundle can therefore allow a video host that the workspace's Bundle blocks, and the request goes through. Keeping a host blocked everywhere means checking every Claude Tag Bundle, so his checker has to read all of them. The Claude Tag API is in beta and open to Claude Enterprise organizations only.